**`configs` holds only the changes**

`configs` on the Claude API's `browser_toolset_20260801` entry needs to list only the member tools you want to change, because any member left out keeps its default. The entry below fits an executor (your code that runs the browser calls) that implements console reads but lacks low-level pointer and key-hold control:

```json
{
  "type": "browser_toolset_20260801",
  "configs": {
    "read_console": { "enabled": true },
    "left_mouse_down": { "enabled": false },
    "left_mouse_up": { "enabled": false },
    "hold_key": { "enabled": false }
  }
}
```